With strict tools on a Claude Messages API request, treat every `stop_reason: "max_tokens"` as a reason to retry at a higher limit. The response can drop the cut-off tool call altogether, so testing whether the last block is `tool_use` may miss it. That last-block test is meant for requests without strict tools. If Resumable Messages (beta) is enabled, its own steps apply instead. This Python SDK retry reuses the first request's `client`, `messages` and `tools` and ignores the block type:

```python
if response.stop_reason == "max_tokens":
    response = client.messages.create(
        model="claude-opus-5-6",
        max_tokens=4096,
        messages=messages,
        tools=tools,
    )
```